A contractor named Tomas is writing his own parser for Claude replies that arrive piece by piece in a warehouse dispatch tool. He hides the typing indicator as soon as the first chunk of text finishes, and now and then an unexpected event in the middle of the stream confuses his state machine.

Knowing the event order of a streaming Claude Messages API response fixes both problems. The evaluation log of the Claude Cookbook guide "Retrieval augmented generation" (July 2, 2024, based on the documentation of that time) gives it as:

1. A `message_start` event.
2. Content blocks, each with start, delta and stop events.
3. `message_delta` events.
4. A final `message_stop` event.

`ping` events may be dispersed throughout the stream. Tomas should treat `message_stop` as the end of the reply, rather than a single block's stop event, and let his parser accept a `ping` at any point.